**How much review does a Claude Code change need?**

Size, risk and audience set the amount of scrutiny. When Claude Code has altered a single simple line, a brief look at the diff is frequently enough. The bar rises once the edits are too large to keep in mind at once, once sensitive areas or destructive actions are involved, or once a teammate is about to receive the work. Those cases call for two reviewers: you, reading the changes with `/diff`, and Claude, checking them from a clean context with `/code-review`.